**Edit and Write tools on a symlink in Claude Code**

Claude Code's Edit and Write tools refuse a write when the path Claude asks to change is itself a symlink, and they direct Claude to the link's target. That refusal doesn't stop every write from crossing a link. A write can still pass through a symlink in two situations: when a directory on the way to the file is a symlink, and when a Bash or PowerShell command does the writing.